In a furniture retailer's low-code workflow builder, each step is a raw HTTP request. The developer has steps that show and extend a showroom team's roster in Claude Enterprise, and she copies the same URL for the step that takes somebody off.

Removal uses a longer path. The Claude Enterprise Admin API handles group membership with three requests:

```
GET    /v1/organizations/rbac_groups/{rbac_group_id}/members
POST   /v1/organizations/rbac_groups/{rbac_group_id}/members
DELETE /v1/organizations/rbac_groups/{rbac_group_id}/members/{user_id}
```

`GET` lists the members, `POST` adds one person identified by `user_id`, and `DELETE` names the user at the end of the path. Listing needs `read:rbac_groups` on the Enterprise Admin API key, and the other two need `write:rbac_groups`.

The workflow should also branch for `scim` groups, those provisioned by the identity provider. Both adding and removing return 400 for them, since the identity provider manages their membership.